Before sharing anything, a freelance web developer wants to try her new Claude Code extension on her own machine. She built it with `/plugin-dev:create-plugin`, the guided plugin-building workflow in Anthropic's plugin-dev plugin, and has reached Phase 7, Testing & Verification.

The first action of that phase is installation. The workflow tells Claude to show her how to test the plugin locally by passing its directory on the command line:

```bash
cc --plugin-dir /path/to/plugin-name
```

She replaces the path with the location of her own plugin folder. The workflow also gives an alternative for project testing: copying the plugin to `.claude-plugin/`. Either route comes before the verification checklist and the per-component tests, since Phase 7 aims to confirm that the plugin works correctly in Claude Code itself.